Someone looking for where Anthropic builds its plugins for Claude Code, the company's agentic terminal coding tool, will find that work in a different repository from anthropics/claude-code. According to the Claude Code README, development of Anthropic's plugins takes place in the claude-plugins-official repository under the anthropics organization on GitHub.